**`cache_control` on the last message block: incremental conversation caching in the Claude Messages API**

`"cache_control": {"type": "ephemeral"}` marks an explicit cache breakpoint, the point up to which Claude prompt caching stores a prompt prefix. When it is placed on the final block of the final message on every turn, the conversation is cached incrementally as it grows. An ongoing chat keeps its context without the same information being processed repeatedly. In this Python SDK call, the last user message has two text blocks, and only the second one carries the marker:

```python
client = anthropic.Anthropic()

response = client.messages.create(
    model="claude-opus-5-6",
    max_tokens=1024,
    messages=[
        # ...earlier turns
        {
            "role": "user",
            "content": [
                {"type": "text", "text": "Good to know."},
                {
                    "type": "text",
                    "text": "Tell me more about Mars.",
                    "cache_control": {"type": "ephemeral"},
                },
            ],
        },
    ],
)
```